**We review yesterday's product reviews every morning, and sending each one to Claude separately feels wasteful. Any smarter approach?**

Batch them. When content moderation doesn't have to happen in real time, you can reduce costs by placing multiple messages in a single prompt's context and asking Claude to assess which of them should be moderated. "Batch" here means several user messages inside one prompt sent to the Claude API, instead of one request per review.

A morning review of yesterday's content fits this well, because nobody is waiting on an instant verdict. Two cautions apply. Larger batches can lower costs but might bring a slight decrease in quality, so test a few sizes. You might also need to raise the `max_tokens` parameter, since a reply covering many reviews can be longer.